Drone survey photos flow into a Python agent that plans follow-up flights over a quarry. Running on Claude Haiku 5.5, it checks with Claude Opus 5.6 repeatedly, and the developer dislikes paying full price for the same history at each check.

Those checks are calls to the advisor tool, a beta Messages API feature (`betas=["advisor-tool-2026-03-01"]`) in which the executor model consults an advisor model. Adding `caching` to the tool definition enables prompt caching for the advisor's own transcript across calls within one conversation:

```python
tools = [
    {
        "type": "advisor_20260301",
        "name": "advisor",
        "model": "claude-opus-5-6",
        "caching": {"type": "ephemeral", "ttl": "5m"},
    }
]
```

Every advisor call then writes a cache entry. The following call reads up to that point and pays only for the segment appended since. This breaks even at roughly three advisor calls, and the setting should stay unchanged for the whole conversation.